On Claude models with always-on thinking, the effort parameter (`output_config.effort` in a Claude API request) is the main control over thinking spend. This matters during a migration. A workload that previously ran without thinking can bill more output tokens after it moves to one of these models, and effort is then the setting to adjust.